**Using the read endpoint as a message lookup**

*I have message IDs in our logs. Can the Safety Cases API fetch whichever one I ask for, as a general history tool?*

It can't serve that purpose. Message reads in the Safety Cases API (beta) exist for investigating Safety Cases, and they reach only messages that one of your organization's Safety Cases lists. On Claude Platform, that limit applies to an access token, which you get with the `flagged_messages:read` scope. On Claude Platform on AWS and on Claude Models on Google Cloud (Anthropic managed), it applies to every read. Take the IDs from a Safety Case's `transcripts` rather than from your logs, and save each message as soon as the case arrives, because messages expire.